**Loop and output changes as latency levers**

Loop and output changes are the kind of Claude API latency lever that alters what the model sees or writes. Three areas belong to this kind: input tokens, the agent loop and output tokens. A developer working here might give the model less to read, change how the agent loop runs, or have the model write less. In the default testing order they come second, after request and display settings (caching, streaming and thinking display) and before tradeoffs.